`json.dumps(d)` called without `sort_keys=True` is a risk to Claude API prompt caching when the resulting string feeds the prompt prefix. The serialization is non-deterministic, so the prefix bytes can differ from one request to the next, and the cache only matches exact bytes. Iterating over a Python `set` while building the prefix carries the same hazard. Sorting the keys makes the JSON output stable:

```python
json.dumps(d)                  # prefix bytes may differ
json.dumps(d, sort_keys=True)  # deterministic key order
```